**Is `b.Content.Content` a typo?** *I inherited Go code that asks Claude to produce CSV reports with code execution. One line ranges over `b.Content.Content`, which looks like a copy-paste slip.*

That doubled name is intended. With the Anthropic Go SDK, `b` is a `BashCodeExecutionToolResultBlock`, `b.Content` is the result union, and the inner `Content` lists the files that Claude wrote while running code. Each entry has one `FileID`, so three reports give three IDs. Because the outer `b.Content` is a union, make sure that the inherited code checks `b.Content.Type` before it ranges over the list. An ID can then be passed to `client.Files.Download`.

```go
if b.Content.Type == "bash_code_execution_result" {
    for _, output := range b.Content.Content {
        fileIDs = append(fileIDs, output.FileID)
    }
}
```